Inside the container of a session created from a Claude Managed Agents deployment (beta API), an uploaded file is found by default at `/mnt/session/uploads/<file_id>` and a cloned repository at `/workspace/<repo-name>`. The first location belongs to a `file` resource, which references a previously uploaded file by `file_id`. The second belongs to a `github_repository` resource, which takes a `url` and can take a `checkout`. To place either one elsewhere, set the optional `mount_path` on its entry in the deployment's `resources`:

```json
{ "type": "file", "file_id": "<file_id>", "mount_path": "/workspace/orders.csv" }
```